# Sandstone and Its Connector for Claude

Sandstone describes itself as "the home for AI-native legal departments," built by legal experts and general counsels (GCs). By its own account, it connects every request, document, company and person tied to legal work into one system.

Legal requests reach a department through many channels. Sandstone's listing on the Claude marketplace names Slack, Teams and email, along with anywhere else the business works. The listing says that when a request comes in through any of these, the legal team starts with full context instead of from scratch.

The Sandstone connector brings that context to Claude. It appears on the Claude marketplace under the tagline "Find and manage legal requests," and it supports three kinds of activity without the user leaving the conversation:

1. A user can search past matters and agreements.
2. A user can pull up the history behind a request.
3. A user can create or update work.

Sandstone sums up the idea in one sentence: "Every piece of past work becomes precedent, not an archive."

The connector's view has a fixed boundary, which is the user's own view. Claude sees only what the user can already see in Sandstone, so a record that is hidden from the user in Sandstone is hidden from Claude as well. Inside that boundary, Claude can look up six kinds of records: requests, tasks, documents, companies, people and teams.